Claude, Anthropic's family of large language models, produces engaging responses. In the current lineup (Claude Fable 5.2, Claude Opus 5.6, Claude Sonnet 5.6 and Claude Haiku 5.5), this trait is a good match for applications that call for rich, human-like interactions. It is not the only style available: a developer who would rather get shorter replies can use prompt engineering, meaning deliberate wording of the prompt, to guide the model toward the length wanted.